Looking back on a closed expense inquiry, a general counsel notices two different mistakes. One witness was never interviewed, and two emails that were collected were never read against each other. He asks whether any tool treats these as separate problems.

The internal-investigation skill in the employment-legal plugin of Anthropic's claude-for-legal repository does. It holds that internal investigations fail in two ways. Coverage gaps are sources that were never gathered, like the missed witness. Synthesis gaps are evidence that was gathered but never connected, like the two emails.

The skill is designed to handle both. It tracks what has and hasn't been gathered. It processes document dumps to surface what matters without burying the attorney. It also maintains a structured log that can be turned into a privileged memo at any point.